An operations director at a retail chain enabled automatic model selection in Claude. Most departments see the new option, but the customer support team does not. Months earlier, she had switched on Efficient mode for that team's role.

That earlier setting explains the gap. Auto is the model router in unified Claude, in beta for Enterprise plan organizations, and members with a role that has Efficient mode on don't get it. The two also conflict at the top level: Auto and Efficient mode can't both be on for the whole organization. The order of steps matters, because Efficient mode has to be turned off and saved first. For the support team, she turns off Efficient mode on their role and saves. An organization-wide rollout likewise begins with turning Efficient mode off and saving, followed by enabling Auto.